**Which Claude Code installers print `Installation was killed before it could finish`**

`Installation was killed before it could finish` is a message from the Claude Code install script that macOS and Linux use. It reports that a signal terminated the `claude install` step. That script also handles installs inside WSL, so the message can appear there too. The native Windows install scripts never print it. The script that produces the message is run like this:

```bash
curl -fsSL https://claude.ai/install.sh | bash
```